**Layout of a breakout directory**

A breakout directory in Anthropic's Agent SDK workshop (`anthropics/agent-sdk-workshop`) always has the same shape:

```
{breakout}/
├── config.py
├── run.py
├── README.md
└── data/
```

`config.py` holds the component picks and the system prompt, and it is the file you edit. `run.py` is the entry point, which you should not touch. `README.md` gives the scenario, test prompts and what to try. `data/` contains the mock JSON that the tools read from. Every breakout also uses the same shared framework in `_shared/`.